**Q: Does tres-wallets-upload point me to any setup docs before I hand over exchange keys?**

Yes, twice. The `tres-wallets-upload` skill in the TRES Finance plugin for Claude Code has Claude show the Tres Finance Exchange Integration Guide in step EX-1, the opening step of its exchange flow, before any exchange is connected. The link is:

https://help.tres.finance/article/integrating-your-exchange-accounts-with-tres-finance

The same link appears again in step EX-3, the credential collection step, where the skill tells Claude to show it first and only then ask for the account's credentials. In EX-1 the wording asks the user to "please review" the guide before connecting an exchange.